# Worked Example: Debugging a Camera Check Page Built on the Zoom Probe SDK

Suppose a developer builds a page that tests a user's camera with the Zoom Probe SDK and hits four failures in turn. Each is handled with checks from "Probe SDK Common Issues", the troubleshooting guide in the Zoom plugin of Anthropic's knowledge-work-plugins repository.

**1. The permission request errors.** The page is being served over `http://`. The guide calls for an HTTPS/secure context and counts `http://`, mixed content and a blocked iframe permissions policy as insecure, so the developer moves the page to HTTPS. The developer also confirms that camera and mic permissions are granted in the browser and that no other app has locked the device.

**2. No devices are detected.** The developer had plugged in a USB camera after opening the page. One of the guide's checks is that external USB or Bluetooth devices are connected before page load, so the developer reloads with the camera attached. For a virtual device, the matching check is that its driver is installed and recognized by the browser.

**3. `diagnoseVideo` shows a blank target.** The code selected the WebGL renderer but supplied an HTMLVideoElement. That element belongs with the `video-tag` renderer, whereas WebGL, WebGL2 and WebGPU take a canvas or offscreen canvas. The developer swaps in a canvas and confirms that the renderer option key matches the chosen renderer as well.

**4. The camera indicator stays active afterward.** This is one symptom of residual resource usage; memory or network usage that persists after leaving the page is the other. Following the guide, the developer calls `stopToDiagnoseVideo` and/or `releaseMediaStream`, calls `stopToDiagnose` when the user exits early, and calls `cleanup()` on route or page teardown.